While tidying her disk, Noor renames a project folder from `draft-site` to `bakery-site` with a Claude Code session still running in it. Soon she notices that the project's hooks no longer seem to fire, and she starts to suspect that she broke the settings themselves.

The rename is the likelier cause. Moving or renaming the project folder can make settings such as its hooks stop applying. Claude Code 2.1.361, released January 6, 2027, added a warning for exactly this situation, and the warning shows the `/cd` command that restores those settings.

On that version, Noor doesn't have to rewrite any hooks. She reads the warning and runs the `/cd` command that it displays, which brings the project's settings back. The same warning covers a folder that was moved to another location instead of renamed.